**Q: In Claude for Law School Clinics, which commands deal with updates and client contact, and where are their limits?**

Three commands in Anthropic's plugin cover this. `/status [audience]` writes a case status summary that is client-facing, internal or court-ready, but it doesn't file anything. `/client-letter [type]` handles routine correspondence: appointment confirmations, document requests and brief updates. It doesn't give substantive advice, which belongs to `/status client` or to a conversation. `/client-comms-log [case]` keeps a communication log for each case, recording calls, emails, letters and in-person contacts. That log is append-only and is a record of communications alone, so it doesn't store substantive legal analysis.